**Raise the quota or keep the old limits**

Operators whose Kubernetes quota or policy caps memory must choose before starting self-hosted Claude Managed Agents 0.20.0. Raising the allowance to 6 GiB per server, or 12 GiB for two servers, lets them start. If you prefer the previous limits on memory and session size, lower what the server asks for instead. Making no choice leaves the server unable to start. The lower figure is `4Gi`, set in `server.resources.limits.memory`.